Three machine accounts run a podcast-ad copy generator: one for the web server, one for nightly jobs and one shared with an older product. The developer expects all three to charge usage to the ad agencies that connect.

With Linked billing (beta on Claude Platform), where agencies pay for Claude usage through their own Claude organizations, a single account has that power. The back end calls the Claude API as a service account, a non-human account in the developer's Claude organization. The one chosen as the OAuth app's operator service account is the only account that can bill linked customers.

Each app needs its own operator, so the shared account is ruled out if it already operates the older product's app. With the Admin role, she selects an eligible account on the app's **Client authentication** tab, under **Operator service account**, and clicks **Save**.